**`cache_control` in four positions: Python SDK pattern for Claude prompt caching**

`"cache_control": {"type": "ephemeral"}` sets a prompt cache breakpoint wherever it is attached. To use four breakpoints in one `client.messages.create` call to the Claude Messages API, attach it to the last tool in `tools`, to the instructions block in `system`, to the knowledge base block that follows it, and to the text block of the final user message. This Python example does so:

```python
client = anthropic.Anthropic()

response = client.messages.create(
    model="claude-opus-5-6",
    max_tokens=1024,
    tools=[
        {
            "name": "search_documents",
            "description": "Search through the knowledge base",
            "input_schema": {
                "type": "object",
                "properties": {
                    "query": {"type": "string", "description": "Search query"}
                },
                "required": ["query"],
            },
        },
        {
            "name": "get_document",
            "description": "Retrieve a specific document by ID",
            "input_schema": {
                "type": "object",
                "properties": {
                    "doc_id": {"type": "string", "description": "Document ID"}
                },
                "required": ["doc_id"],
            },
            "cache_control": {"type": "ephemeral"},
        },
    ],
    system=[
        {
            "type": "text",
            "text": "You are a helpful research assistant with access to a document knowledge base.",
            "cache_control": {"type": "ephemeral"},
        },
        {
            "type": "text",
            "text": "# Knowledge Base Context\n\n[Documents...]",
            "cache_control": {"type": "ephemeral"},
        },
    ],
    messages=[
        # ...earlier turns
        {
            "role": "user",
            "content": [
                {
                    "type": "text",
                    "text": "Yes, please tell me about the Perseverance rover specifically.",
                    "cache_control": {"type": "ephemeral"},
                }
            ],
        },
    ],
)
```